**Do I really have to switch on every feature one by one for a "Full Access" role in Claude Enterprise?**

No. The Capabilities tab of a custom role, which you reach from Organization settings > Roles, gives you two approaches. You can enable capabilities individually, which fits a narrow role such as one that only adds Cowork. Or you can select "All capabilities" or "All generally available" to grant everything at once, which fits the full-access tier you're describing.

One limit still applies: a custom role can't grant a feature that is toggled off at the organization level, so check that the features you expect are enabled in Organization settings > Capabilities.